**One install hasn't switched yet: can the old token go?**

No. If three installs of a Claude Enterprise MCP tunnel stack shared a token and only two have moved to its replacement, revoking now would disconnect the third. Wait until every install has switched. The credential in question is the old connect token, which the tunnel client reads when it starts, and revoking it comes after the whole switch is complete. This sequence covers ordinary replacement, such as a token nearing expiry. If the token leaked, follow the procedure for responding to a leaked credential, even on a research preview tunnel.